Parsing code may meet a Claude Messages API reply with an `id`, `"type": "message"`, `"role": "assistant"`, a `model` and a `usage` object, yet nothing to display. One such reply from `claude-opus-5-5` includes these fields:

```json
"content": [],
"stop_reason": "refusal",
"stop_sequence": null,
"usage": { "input_tokens": 412, "output_tokens": 0 }
```

The prompt's 412 tokens were counted and none were generated. The shape is that of a regular message, and `stop_reason` reveals what happened: this is a refusal that came before any output, issued when a safety classifier declined the request.